Tomasz works in revenue operations and is writing an internal guide for colleagues who want to discover accounts, partners and contacts from within Claude. Before drafting it, he needs an accurate count of what the Crossbeam integration offers and the exact names of its lookup functions.

The Crossbeam plugin in the Claude marketplace lists 16 tools in total. Five of them begin with "find":

```
find_new_accounts
find_overlapping_accounts_and_leads
find_overlapping_partners
find_partner_recommendations
find_partner_shared_contacts
```

These come through the Crossbeam MCP Server, which the plugin's listing says lets Claude securely access partner and account data. Tomasz can copy these five names into his guide exactly as written, noting that the remaining eleven tools carry other prefixes such as "get," "invite," "open" and "search."